CEL, the Common Expression Language, is what goes in the `condition` matcher of an Anthropic federation rule. For Workload Identity Federation (WIF) from Google Kubernetes Engine (GKE) to the Claude API, such an expression can scope access to a specific cluster or node pool:

```text
claims.google.compute_engine.project_id == "my-project"
```

The expression can refer to `google.compute_engine.project_id`, `google.compute_engine.zone` and `google.compute_engine.instance_name`. A GKE identity token includes these three claims when it is requested with `format=full`.